Where local law will not give effect to the GNU General Public License's warranty disclaimer or its limitation of liability as written, version 3 supplies a fallback. Courts reviewing the matter shall apply whichever local law comes closest to an absolute waiver of all civil liability connected with the program, unless a copy came with a warranty or assumption of liability in return for a fee. That instruction is section 17 of GPLv3, which interprets sections 15 and 16 and is reproduced in Anthropic's anthropics/skills repository for FFmpeg 7.0.2.